**My Java tool fetches a long report. Which content type lets me flag that text for caching?**

Use block content. In Anthropic's Java SDK, a `BetaRunnableTool` (a tool the beta tool runner executes for Claude) should return `BetaToolResultBlockParam.Content.ofBlocks(...)` in place of `ofString()`. The list holds a text block, and the cache setting goes on that block's builder:

```java
return BetaToolResultBlockParam.Content.ofBlocks(List.of(
    BetaToolResultBlockParam.Content.Block.ofText(
        BetaTextBlockParam.builder()
            .text(largeResult)
            .cacheControl(BetaCacheControlEphemeral.builder().build())
            .build())));
```

`largeResult` is the string containing your report. The marker enables prompt caching for that text. It belongs on the inner text block because the Java runner does not currently support setting `cache_control` on the outer `tool_result` block.